**Can I base a runbook for strict tool failures on "When a call doesn't match" if we run Claude Fable 5?**

Mostly no. That part of Anthropic's Strict tool use guide covers only models later than Claude 5.5, and so does the troubleshooting entry "A strict tool call is missing or cut off." Claude Fable 5 falls in the earlier group, along with Claude Mythos Preview and every model numbered 5.5 or lower, so most of that material doesn't describe your `strict: true` tools.

Two pieces do belong in the runbook. The warning in Strict tool use about when to run tool calls applies to all models. The troubleshooting advice to run tools only at `tool_use` also holds for Claude Fable 5. Note as well that Claude Fable 5 doesn't return the `schema_enforcement_failed` stop reason.